# Worked example: a session in the Claude Code VS Code extension, version 2.1.332

Priya uses Claude Code in VS Code. Her session shows four behaviors introduced in 2.1.332, released November 25, 2026.

She resumes yesterday's conversation, and a notice says that its earlier messages weren't loaded. The terminal already showed this notice, and the release brought it to VS Code and Desktop's Code tab.

Priya dictates her request and pauses for about 30 seconds to think. Under the old limits, 15 seconds without recognized speech or 2 minutes in total would have ended dictation. The release raised them to 60 seconds and 10 minutes in VS Code, so the microphone is still on when she continues. Tap-mode dictation got the same two limits; when one is reached it keeps the text unsent, and the next tap adds to it.

From Accept edits she enters plan mode. Claude wants to run a command that no auto mode safety check can judge. Earlier versions refused in this case. Version 2.1.332 changed plan mode in VS Code and the desktop app's Code tab to ask for approval instead, for plans entered from Manual or Accept edits, so Priya gets to decide.

Later a warning reports that part of the session couldn't be saved and explains how to save it with `/compact`. She runs the command.

Her colleague asks about a footer line in his own Claude Code session. That line, also new in 2.1.332, stays while a flagged message has the session on a different model. Choosing a model with `/model` ends it.